**Connector details and user details in a Connector Request**

In the sample response of Get Connector Request, an endpoint of the Claude API's Connectors API (beta, Claude Enterprise only), a connector's name, description and URLs sit in one nested object, while a user's name, email address and ID sit in another:

```json
{
  "directory_connector": {
    "id": "id",
    "description": "description",
    "directory_url": "directory_url",
    "name": "name",
    "type": "directory_connector",
    "url": "url"
  },
  "resolved_by": {
    "email_address": "email_address",
    "name": "name",
    "type": "user_actor",
    "user_id": "user_id"
  }
}
```

The excerpt omits the other top-level fields. The connector fields belong to `directory_connector`, and the `"user_actor"` fields belong to `resolved_by`.